# Annotated commit log from a Rust workspace that calls Claude

The workspace has two binaries built on the `anthropic` crate (beta): `chat`, which uses the Claude API directly, and `report`, which uses Amazon Bedrock.

**`chat: append the whole reply to history`**
The binary uses compaction, a beta context management feature. It had been saving `message.text()` as the assistant turn, which discards compaction blocks. It now runs `params = params.add_message(message);`, which retains them.

**`chat: detect the enforced spend limit`**
Added a guard for one specific API failure. The code is wrapped in `Some(&...)` because `error_code()` is compared against an optional reference.

```rust
Err(CallError::Api(error))
    if error.error_code() == Some(&anthropic::error::ErrorCode::EnforcedSpendLimitReached) =>
{
    eprintln!("Spend limit reached: {error}");
}
```

**`report: add Bedrock client`**
Ran `cargo add anthropic --features bedrock` and built the client:

```rust
let client = anthropic::platforms::bedrock_mantle::ClientBuilder::from_env()
    .region("us-east-1")
    .build()?;
```

A comment beside it warns that a model available on `bedrock-runtime` only, Claude Opus 5.6 for instance, requires the `bedrock` module instead.

**`report: send anthropic-version for the older model`**
The report job targets a model in the Claude 4.6 and earlier group. On Bedrock those calls need a version header, and no earlier Rust release exists that could be pinned in its place. Since this client is `bedrock_mantle`, the call gains `.header("anthropic-version", "2023-06-01")`. Outside `bedrock_mantle`, the Bedrock value is `"bedrock-2023-05-31"`.